Five problems with an Anthropic MCP tunnel have entries in a ready-made troubleshooting matrix: a failed TLS handshake, `routes` not being written as a map, permissions on `tls.key`, config that is not hot-reloaded, and validation of upstream IPs. Basic guidance on rotating the token and renewing certificates comes with it. All of this ships inside `/create-docker-mcp-tunnel`, the command of the mcp-tunnels plugin.